**I'm new to connecting accounts to an AI assistant. If I hook up WeTransfer to Claude, does the assistant see my password, and can I undo it later?**

The WeTransfer plugin's listing in the Claude marketplace says that the assistant never sees your WeTransfer password. According to the listing, you sign in securely with your WeTransfer account, and the assistant "only ever gets permission to send files on your behalf". The connection is also reversible: you can disconnect at any time, and doing so revokes the access you granted.